Priya builds a recipe-costing web app for small bakeries, and she wants people who already have a Claude account to be able to get in without filling out a new registration form. Her question is where a developer starts.

Anthropic's Claude changelog entry of December 16, 2026 gives the route. Developers can add Claude as a sign-in option to their plugin, app, or website, so Priya's web app fits even though it is not a plugin. There are two steps: she creates an app in the Claude Console, and then she follows the steps in the docs.

Signing in with Claude is in beta on the Free, Pro, Max, Ultra, and Team plans, and Anthropic says it is for account creation and login only, which matches what Priya needs it for.